Code that assembles a JSON schema at runtime can easily emit a construct that the Claude API rejects. With structured outputs, where Claude's reply follows the schema placed in `output_config.format`, such a construct produces a 400 error rather than a reply. The generator therefore has to stay within the subset of JSON Schema that the feature accepts, and it should close each object with `additionalProperties: false`. What counts as part of that subset is settled by the structured outputs schema rules.